**Q: We're full up on tunnel clients, and the certificate option change needs a whole extra install. How do people free a slot on a Claude Enterprise MCP tunnel?**

It depends on what fills the slots. All installs together should total at most three tunnel clients (pods and hosts), or one can be refused. If the tunnel has two added hosts, remove one added host first. On Helm, if three clients already run, lower `gateway.replicaCount` on one install and apply the change first. Either action comes before you set up the second install. A removed host isn't gone for good: you add it back near the end, with the second install as its first host, once that install has passed the setup page's tool call test.